"Multimodel strategy" is the Claude Platform term for using two tiers of model inside one application: a lower-cost Claude model and a frontier model, paired together. The application does not send every step to one model, and each of the two handles part of the work. The pairing commonly takes one of two shapes. An executor can escalate hard decisions to an advisor, or an orchestrator can delegate bulk work to lower-cost workers. In both shapes the aim is to have most tokens billed at the lower rate.